You open a Claude Code cloud session and can't switch on auto-fix for your GitHub pull request. Check whether PR Steward, which watches pull requests and pushes commits to their branches, handles your pull requests in that repository. Where it does, the session's **Auto-fix** toggle can't be used. Getting auto-fix back there means turning off PR Steward for yourself.